**Q: I wrote a skill and expected it to show up as a new tool in Claude Code. Isn't that how you add tools?**

No, a skill and a custom tool are different extensions. A skill is a reusable prompt-based workflow, and Claude Code runs it through the existing `Skill` tool, so writing one does not add a new tool entry. If you want Claude to have custom tools beyond the built-in set, connect an MCP server to Claude Code. Choose by what you need: connect an MCP server for a new tool, and write a skill for a prompt-based workflow that you want to reuse. Your skill not appearing as its own tool entry is the expected behavior.